**I've been assuming one call in the Lumin extension returns both a user's profile and their workspaces. Is there a single tool for that?**

The Lumin extension in the Claude marketplace lists a separate tool for each of those jobs. `get_lumin_user_information` accesses a user's profile, while `get_workspace_list_of_user_on_lumin` lists that user's Lumin workspaces. These two account tools match the listing's description of accessing user profiles and browsing workspaces. Pick the first when you want information about the user, and the second when you want to see which workspaces the user has on Lumin.